Picture a team moving to a new Claude Managed Agents environment while sessions on the old one are still at work. Deleting the old environment is not possible at that point, since deletion requires that no session reference it. Making it read-only leaves those sessions running, and in the Ruby SDK that is `client.beta.environments.archive`:

```ruby
client.beta.environments.archive(environment.id)
```

An environment with no sessions referring to it can be removed with `client.beta.environments.delete(environment.id)`.